An online bike shop runs two Claude API bots: a parts-lookup bot on Claude Haiku 5.5 and a repair-advice bot on Claude Sonnet 5.5. Both contain the same bug, which alters the start of the prompt mid-chat. The owner asks how hard it hits each one per token.

When the prompt cache is invalidated, the affected prefix is written again. A 5-minute cache write costs 1.25x the input price, and the read it replaces is priced by model:

| Model | Cache read | Write versus read |
| --- | --- | --- |
| Claude Opus 5.5 | 0.05x input price | 25 times |
| Claude Sonnet 5.5 | 0.05x input price | 25 times |
| Claude Haiku 5.5 | 0.1x input price | 12.5 times |

At list prices, then, each rewritten token costs 25 times a read on the repair bot and 12.5 times on the parts bot.